`messages` and `unsafe_categories` are the two inputs of `batch_moderate_messages`, Anthropic's example Python function for moderating content in batches with Claude. The first holds the texts to evaluate, and the second holds the names of the content categories considered unsafe. From them the function assembles a single string, `assessment_prompt`, sends it in one Claude API call that covers the entire batch, and returns the JSON assessment after parsing it.

```python
response_obj = batch_moderate_messages(user_comments, unsafe_categories)
```

In this call, `user_comments` fills the `messages` argument, and `response_obj` receives the parsed result.